Every Claude call in a greeting-card generator carries two randomness knobs copied from a tutorial, and every one of those calls breaks after the library upgrade. The developer is tempted to smuggle the settings through some other argument.

On the `anthropic` Python SDK 1.x, the sampling parameters `temperature`, `top_p` and `top_k` break as arguments to SDK calls. The default fix is to delete them. Moving them into `extra_body` is justified only when all three of these hold:

- the code still sends API version `2023-06-01` after the upgrade;
- the call is pinned to an older model;
- the code visibly depends on the setting.

```python
extra_body = {"temperature": 0.2}
```

SDK 1.x sends `2023-06-01`, while 2.x sends `2026-10-21`. Values pasted from a tutorial fail the third condition, so the card generator simply removes them.